Tier 2 sampling selects the twenty to fifty cases that receive a close read during an audit of a Claude API eval, a scored test suite. The selection rule depends on one field. When cases have `tags[0]`, the sample is stratified across its values. When that field does not exist, cases are drawn uniformly at random. The per-case checks, such as confirming that a reference solution exists and passes the grader, are then applied to the sampled cases.